A call to `runner.setNextParams()` inside the loop flags the current turn as user-managed in the Java SDK's tool runner, a beta helper that automates tool calls on the Claude API. User-managed means that the runner skips its automatic append: the message it just yielded is discarded, and the next iteration sends the supplied parameters unchanged. Existing values are available from `runner.params()`, which is a convenient base for the replacement.

```java
runner.setNextParams(runner.params().toBuilder()
    .maxTokens(2048)
    .build());
```